**Q: I assumed machine learning only came to protein structure prediction in the last few years. Does Garvan's experience match that?**

No. Professor Sarah Kummerfeld, Chief Scientific Officer of the Garvan Institute of Medical Research, said in a Q&A with Anthropic that "we've been using machine learning in this space for a long time." She recalled working on protein structure prediction twenty-five years before the interview. She and her colleagues were using machine learning then, getting about 60% accuracy, and thought they were doing pretty well.

What changed, by her account, was the quality of the models. Kummerfeld said they had become so much better that protein structure can be predicted using machine learning without doing an experiment.